**Q: Our OAuth logs clearly show the token being issued, yet the Claude connector for our MCP server still won't connect. Who do I tell, and what do they need?**

When the OAuth flow finishes successfully on your side and the connection fails anyway, file a GitHub issue at https://github.com/anthropics/claude-ai-mcp/issues. Include two things. The first is the reference ID for the failure, a value starting with `ofid_` that you can copy from the error URL after reproducing the problem. The second is the set of timestamps from your server's OAuth logs. "Finishes successfully" here means that you can see the token issued in your own logs.